The personal AI use policy is the culminating artifact of the Claude Academy course "AI Fluency for Creative Work". The final lesson of the course assembles it from four pieces that the learner has already built: the articulation, the lens analyses, the decision memo and the role map. The lesson "AI roles as Delegation outcomes", in which learners map their AI touchpoints to roles, comes directly before that final lesson.